**Can Claude Desktop show both our daily and monthly spend caps?**

*Our LLM gateway has a daily and a monthly dollar cap per person. I expected both to appear if I return two `spend` entries from `/api/oauth/usage`.*

Only one will appear. Claude Desktop displays a single spend limit: the entry marked `"is_active": true`. Put that flag on the cap you want the user to see.

The `group` field states that limit's period and accepts `daily`, `weekly`, or `monthly`:

```json
{
  "kind": "spend",
  "group": "daily",
  "percent": 54,
  "resets_at": "2027-01-06T00:00:00Z",
  "is_active": true
}
```

The amounts for the displayed limit go in the response's `extra_usage` object, and its `utilization` field supplies the share used that the app shows.